`allowedEgressHosts` decides whether the charts and diagrams that Claude draws can load outside resources in third-party (3P) deployments of Claude Desktop. Version 20.3155.1 (2026-12-24) let them load libraries, maps, and fonts from cdnjs, jsDelivr, unpkg, esm.sh, and Google Fonts. The condition is that the setting is `*` or lists those sites.